A ski resort publishes a snow report that a Claude agent writes before the lifts open. The developer counts sessions each week to judge reliability, but a morning on which nothing started leaves nothing to count.

Claude Managed Agents (beta) keeps a record for this case. A scheduled deployment starts agent sessions on a cron schedule, and every attempt to trigger it generates a deployment run, whether the attempt succeeds or fails. A trigger can fail because the `environment` resource has been archived, for example, or because session creation is rate-limited. Since runs track successes and failures independently of the session lifecycle, the missing morning appears as a failed run. In Python, the resort's history is listed like this:

```python
for run in client.beta.deployment_runs.list(
    deployment_id=deployment.id,
):
    print(run.created_at, run.session_id or run.error.type)
```